Verification by Anthropic is the condition for using one Claude model that otherwise mirrors Claude Fable 5.1. An organization starts the request either through its account team at Anthropic, AWS or Google Cloud, or with an application to whichever Anthropic verification program matches its use case, for example the Cyber Verification Program. The model reserved for verified organizations is Claude Mythos 5.1. It costs what Claude Fable 5.1 costs, has the same specifications, and offers the same capabilities; an unverified organization cannot use it.